**Q: I work in regulatory affairs. Could I have Claude use the Arca Life Sciences plugin to read our company's private exchanges with the FDA and then send in a submission for us?**

It can do neither. The Claude marketplace listing for Arca Life Sciences, also titled Arca FDA, Trials & PubMed, states that the plugin has no access to private documents, patient data or non-public FDA correspondence. It searches public records only, and it is read-only. The listing also says the plugin cannot file reports or submissions, so any filing has to happen through some other channel. One more limit applies to everything it returns: the listing labels the output "Research material, not medical advice."